**When the Automations.app plugin reviews ad creatives, my understanding is that it wants a like-for-like comparison between variants. Have I got that right?**

Yes. The ads-creative-review skill in the Ads Reporting & Optimization - Automations.app plugin tells Claude to compare variants that are comparable on six counts: audiences, objectives, bidding, placements, dates and traffic. Two creatives that ran to very different audiences or under different bidding would not meet that instruction. The skill is intended for use when creative performance is the primary task, and it is one of 18 read-only skills that Automations.app ships in this Claude marketplace plugin.